**Controlling which skills a Cowork session gets**

To have a skill present in Cowork, whether you work interactively or the session runs on a schedule, enable it for your claude.ai account. Each Cowork session syncs the account's enabled skills when it starts. Saving the skill in the local Claude Code folder `~/.claude/skills/` doesn't accomplish this, because Cowork sessions leave that folder unread. The page where you manage the account's skills is claude.ai/customize/skills/yours.